**Q: For a "CORS blocked" error, I assume the riv2025-long-horizon-coding-agent-demo guide sends the agent to the backend's configuration. Is that right?**

That's right. The Debugging Guide in Anthropic's archived `riv2025-long-horizon-coding-agent-demo` repository lists "CORS blocked" among its common issues and gives three checks. The agent first looks at the backend CORS middleware. It then verifies that the allowed origins include `http://localhost:<frontend_port>`, where `<frontend_port>` is a placeholder for the port the frontend runs on. Finally, it checks how preflight OPTIONS requests are handled.

CORS also comes up in the guide's integration advice, where checking the CORS configuration is the first item listed for a frontend that can't reach the backend.